**Our Claude tutoring chat keeps the whole history, and students wander off for twenty minutes to work on a problem. Which prompt cache lifetime fits?**

The 1-hour one. A long stored conversation in which you expect the user might not respond within the next 5 minutes is a typical workload for it. Under the default 5-minute lifetime, the cached history would have expired by the time the student returns. Add `"ttl": "1h"` to the `cache_control` definition and expect an additional cost over the 5-minute cache.

Agent systems have a matching case: an agentic side-agent that takes longer than 5 minutes to finish. Both workloads reuse a prompt less often than every 5 minutes but more often than every hour.